When an Instagram professional account has boosted posts or runs paid Meta Ads, its owner may want to see organic performance apart from the paid figures. The Claude marketplace plugin Instagram Insights – Automations.app includes a read-only skill that draws this line between organic results on one side and boosted posts and Meta Ads reporting on the other, and that skill is `instagram-organic-vs-paid`.